Two jobs around Claude Platform user profiles have different credential requirements. To send an end customer's user profile ID on a request, it is enough to hold a credential from the organization serving that customer that is able to call the Messages API. Creating or managing the profiles asks for more, though you can do it without an Admin API key. That job takes the developer role or higher and an access token for the organization, such as one from Workload Identity Federation, carrying the `workspace:developer` scope.